# Design note: stdin versus environment in Claude Code command hooks

A command hook in Claude Code, a shell command run on a lifecycle event, can learn about its situation from two places: the JSON it is sent and the environment it inherits. This note sets out what our hooks take from each.

**Event context comes from the JSON.** Command hooks get it on stdin, while HTTP hooks get it as the POST request body. It combines event-specific fields with common ones such as `session_id` for the current session, `cwd` for the working directory at invocation, and `hook_event_name` for the event that fired.

**Effort can come from either place.** The `effort.level` value is one of `"low"`, `"medium"`, `"high"`, `"xhigh"` or `"max"`, and it includes a level set by a skill, a subagent or `ultrathink`. The `effort` object is sent on models with effort, for events with a tool-use context such as `PreToolUse`, `PostToolUse`, `Stop` and `SubagentStop`. A short shell hook can skip JSON parsing because `$CLAUDE_EFFORT` holds the same level:

```bash
echo "effort: $CLAUDE_EFFORT" >> /tmp/effort.log
```

**The environment is inherited with removals.** The hook process starts from the parent environment, and Claude Code strips variables out of it. Our hooks therefore don't depend on any of these:

- The `OTEL_*` exporter variables.
- `CLAUDE_CODE_OAUTH_TOKEN`. Hooks from some official Anthropic plugins can get it under the name `ANTHROPIC_AUTH_TOKEN`.
- The variables that the environment scrub covers, which most hooks lose when `CLAUDE_CODE_SUBPROCESS_ENV_SCRUB` is `1`.
- Anthropic credentials, in a session that gets the HIPAA configuration.

The list isn't exhaustive, so each hook checks that a variable is set before using it.